Placing a Model Context Protocol (MCP) server in the wrong toggle list of `~/.claude.json` has no effect in Claude Code, because only one list is checked for any given server. No precedence rule exists between the two. A built-in server that defaults to off, such as `computer-use`, is governed by `enabledMcpServers`, so its name is ignored in `disabledMcpServers`. For a regular server the reverse holds: the opt-out list `disabledMcpServers` counts, and an entry in `enabledMcpServers` is ignored.